# Visual and interactive responses in the Claude apps

Plain text is not always the clearest way to answer a question. In the Claude apps, Claude can reply with visual content, either in place of a text answer or next to one, when the information is easier to take in at a glance. This content falls into three groups.

**Data display widgets** present real-world data. There are two of them: weather, which shows conditions and forecasts, and recipes, which appear as formatted cards.

**Custom visuals** are diagrams, charts or interactive elements that Claude builds from scratch inside the conversation. A question about how something works might be answered with a flowchart, and an uploaded CSV file can become a chart that the user explores. The feature is in beta and runs on web and desktop only. What separates it from the widgets is where the content comes from. Weather and recipe displays draw on a fixed data source, while a custom visual has none: Claude generates its layout, logic and interactivity for the particular question asked.

**Interactive inputs** run in the opposite direction. They let Claude ask the user a structured question that can be answered by clicking or tapping instead of typing.

## Availability

All Claude users have access to visual responses and interactive content. The weather and recipe widgets carry extra conditions. Web search must be enabled for them to work, and data display content needs an active internet connection, so connectivity problems may affect it. These two widgets also render only on web and desktop. Claude for iOS and Android delivers the same weather and recipe information as text.